**Q: What do I actually put in an MCP `events/poll` request?**

SEP-3415 (Final, created 2026-10-05), which defines the MCP Events extension, gives the request five parameters. `name` is the event type, `arguments` holds the subscription arguments, and `cursor` is the position to resume from, with `null` meaning "start from now". Two more are optional: `maxAgeMs` tells the server not to replay events older than that many milliseconds, and `maxEvents` caps how many events come back. The example parameters are:

```json
{
  "name": "email.received",
  "arguments": {
    "from": "*@anthropic.com",
    "redact_pii": true
  },
  "cursor": null,
  "maxAgeMs": 300000,
  "maxEvents": 50
}
```

This shape is the design as accepted; the current MCP specification holds the authoritative requirements.